**Reading and writing Claude model aliases**

Every request to the Claude API names a model by a string, and the recommended string is the model's alias. An alias such as `claude-opus-5-6` or `claude-haiku-4-5` has three parts: the prefix `claude`, the family name in lower case, and the version number.

The version is where spelling mistakes creep in. A friendly name writes it with a dot and the alias writes it with a hyphen, so Claude Opus 4.8 becomes `claude-opus-4-8`. A whole-number version carries no minor part, which gives `claude-fable-5`, `claude-mythos-5`, `claude-opus-5` and `claude-sonnet-5`.

Both rules are visible in two groups of Active models:

| Friendly name | Alias |
|---|---|
| Claude Fable 5.2 | `claude-fable-5-2` |
| Claude Fable 5.1 | `claude-fable-5-1` |
| Claude Fable 5 | `claude-fable-5` |
| Claude Opus 5.6 | `claude-opus-5-6` |
| Claude Opus 5.5 | `claude-opus-5-5` |
| Claude Opus 5 | `claude-opus-5` |

All six have a 1M-token context window and can produce up to 128K output tokens.

A second kind of identifier, the dated full ID, exists for just one of the 18 current models. Claude Haiku 4.5 is listed both as `claude-haiku-4-5` and as `claude-haiku-4-5-20251001`, and the alias remains the form to use. That model, which is also Active, has the smallest limits of the current set: 200K tokens of context and 64K of output.

The pattern helps in recognizing and checking an alias, but it is not a way to make one up. A guessed or constructed model ID that turns out to be incorrect causes an API error, so the string should be one that Anthropic has published.